**Can Claude Fable 5 look at a screenshot and draw me a corrected version? Also, how big can requests and replies get?**

It can look at the screenshot, but it cannot draw one back. Claude Fable 5 accepts text and images as input and produces only text, so its reply would describe the corrections in writing.

Two size limits apply. The context window of Claude Fable 5 is 1M tokens. Its maximum output is 128K tokens, a figure that is the limit on the synchronous Messages API. Keep the numbers separate when you design the feature: the 1M-token window does not mean a single reply can run to 1M tokens. Claude Fable 5 is a legacy model, and Claude Fable 5.2, the current Fable model, has the same 1M context and 128K output limits.